Up to 102,400 bytes (100 kB) of UTF-8 text can be written into a Managed Agents memory in one update on Amazon Bedrock. That limit applies to the `content` body parameter of the beta Update a Memory endpoint, `POST /anthropic/v1/memory_stores/{memory_store_id}/memories/{memory_id}`. The parameter is optional and accepts a string or null. A caller who wants to rename a memory without touching its text leaves the parameter out and sends only the new path:

```json
{"path": "/notes/renamed.md"}
```